**Why don't browser tool arguments trickle in when I stream?**

*I expected to assemble Claude's click and navigate arguments piece by piece from the stream. With the browser toolset on the Messages API, they show up in one chunk. Is my stream handler broken?*

Your handler is fine. The browser use tool (`browser_toolset_20260801`) supports whole-input streaming only. The toolset bundles individual tools called members, such as `navigate` and `left_click`. When you stream a request, the `input` for each member call arrives as a single, complete `input_json_delta` event instead of a series of fragments. Expect one delta per call that already holds the full arguments. Adding the `fine-grained-tool-streaming-2025-05-14` beta header won't change this: the API rejects a browser toolset request carrying that header with an `invalid_request_error`.